**Q: My test user approved fine and the callback checks passed, yet swapping the code for tokens fails with `unauthorized_client`. Did I botch PKCE?**

Probably not. In Claude Platform's Linked billing (beta), a wrong PKCE verifier produces `invalid_grant`. When the exchange at `https://auth.claude.com/v1/oauth/token` answers `unauthorized_client`, the usual cause is your app's configuration, so check for these three conditions:

- The app has no operator service account, the identity your back end uses to send billed requests.
- The app has no default workspace.
- The app's workspace has been archived.

An app set up for Linked billing needs client authentication, an operator service account, and a default workspace.